**Q: System role outranks everything, right? So forwarding a user's interruption as a system message after tool results should be the safest route on any Claude model.**

That doesn't hold for Claude Sonnet 5.5 and Claude Haiku 5.5. Both models are trained to resist prompt injection arriving through tool results, so they might regard a system message placed right after a tool result as untrusted text and ignore it. The user's request could go unheeded.

On those two models in the Claude Messages API, add the user's words as a `text` block after the last `tool_result`, inside the same `user` message. On other models that support mid-conversation system messages, relaying the user's input through a `role: "system"` message after the tool results remains an option.